All 12 claude-for-legal plugins are affected when a user changes their company name, industry, jurisdictions, practice setting or stage, because those values are shared. The Legal Builder Hub `customize` skill from Anthropic instructs Claude to say so, with the note "This change affects all 12 plugins — any plugin that reads your jurisdiction footprint now sees [new value]." Such edits are written to the shared file `~/.claude/plugins/config/claude-for-legal/company-profile.md`.